**Briefing: ROI reporting for Claude Code on Google Cloud**

*Basis.* This briefing summarizes guidance from a claude.com article dated October 27, 2026, "Manage costs and demonstrate ROI for Claude Code on Google Cloud."

*What stakeholders receive.* People who must analyze the return on investment (ROI) and business impact of Claude Code need usage connected to outcomes. According to the article, an organization gets there by tracking how Claude Code is actually used and correlating those metrics to the value gained, after which it can deliver them to those stakeholders. The metrics fall into three dimensions: usage, developer satisfaction, and impact.

*How the numbers are produced.* Reporting is one part of a three-lever framework, control → track → prove. Control governs and apportions usage and costs, track makes the spend visible, and prove maps usage to ROI. The article calls the framework "a continuous loop": the organization opens with reasonable default settings, and incoming usage data then guides refinements for particular roles and teams.

*What to expect over time.* The article anticipates change on two fronts. The ways organizations use Claude Code on Google Cloud will evolve, and so will the value they derive from that use. It attributes both shifts to the amount and the type of work delegated to Claude, which it says keep getting deeper and more diverse.

*Status of the framework.* Against that expected change, the article offers control → track → prove as "a stable starting point for measuring every aspect and outcome" of a Claude Code deployment.